A team bringing its Claude Platform federation setup under infrastructure as code may already have issuers, rules or service accounts in its organization. The right step for these is importing rather than creating them a second time: call the Admin API's Workload Identity Federation list endpoints to find them, and add them to the infrastructure-as-code state. This guidance covers anything made earlier with the Claude Console's **Connect workload** wizard.